**Q: I've been told the machine decision on the morning-plant-pulse short page has a hard length limit of four sentences. True? And what goes in them?**

True. On the short Operations page from the Claude for Manufacturing plugin, the machine decision concerns the worst asset by downtime month to date, and it runs to four sentences at most. Its components are:

- "Safety status: not assessed", whenever there is no diagnosis since the last failure.
- The actions.
- One evidence line.
- "Precaution, not a finding: …", included only with lockout advice.

The first and last components are conditional: the safety label depends on the diagnosis history, and the precaution wording depends on whether lockout is advised.